**Worked example: tracing one advisor consultation in Claude Managed Agents**

Suppose an agent on `claude-sonnet-5-6` has `claude-opus-5-6` as its advisor, the model that the session's primary thread can consult for guidance. Partway through a backend task in a Claude Managed Agents (beta) session, the agent asks the advisor to review its work before finishing.

The platform spawns a thread, a separate event stream within the session, for this one consultation. The thread is named `anthropic.advisor` and terminates itself when it is done. The events typically come in this order:

| Step | Event | Where the reserved name appears |
|---|---|---|
| 1 | `session.thread_created` | `agent_name` |
| 2 | `session.thread_status_running` | `agent_name` |
| 3 | `agent.thread_message_received` (the advice) | `from_agent_name` |
| 4 | `session.thread_status_idle`, `stop_reason: end_turn` | `agent_name` |
| 5 | `session.thread_status_terminated` | `agent_name` |

Step 3 is the delivery to the primary thread. Claude Opus 5.6 is a redacted advisor, so the content that the client finds there is `[{"type": "redacted"}]`, even though the agent has the advice server-side.

Two events that you might expect are missing from the trace. A consultation produces no `agent.tool_use` and no `agent.thread_message_sent`, so a log built on those event types records nothing for it.

The table shows a typical sequence, and it is not a promise. The advice may arrive after the advisor thread's idle or terminated event. To know that delivery happened, look for `agent.thread_message_received` with `from_agent_name` equal to `anthropic.advisor`.